Reusing a container across requests on the Claude API calls for passing its identifier. A request in a Message Batch can do so in either of two forms, a string or a `BetaContainerParams` object, and it may also send null or leave the field out. Within the request's `params` in the beta `POST /v1/messages/batches` body, the identifier goes in the `container` parameter.